**How do I unsubscribe from Zoom Video SDK for Web events, and does it matter if I skip it?**

Call the client's `off()` method with the event name and the handler function. It matters: the event-handling guide in the partner-built Zoom plugin, part of Anthropic's knowledge-work-plugins repository, says to use `off()` for cleanup to prevent memory leaks.

```javascript
client.off('event-name', handlerFunction);
```

The guide's `ZoomEventHandler` example class stores each handler it registers in a `Map`, then removes them all in a `destroy()` method, which it calls when `connection-change` reports the `'Closed'` state:

```javascript
destroy() {
  this.handlers.forEach((handler, event) => {
    this.client.off(event, handler);
  });
  this.handlers.clear();
}
```